The written answer is encrypted with your key, while the value, the control and the attester's account are not. That split describes how Anthropic stores an attestation from the Security posture page in claude.ai, where the answer is the comment and the other items are fields. An exception covers comments saved before your key took effect, which remain under Anthropic's key. The data-handling setting behind this behavior is customer-managed encryption keys, abbreviated CMEK.